**Q: When math-olympiad finds a hole in a proof, I'd guess the agent fixing it gets the solver's original reasoning back so it can see what went wrong. True?**

No. In step 6 of the math-olympiad skill (anthropics/claude-plugins-official), a hole found in verification leads to launching a reviser agent, which receives the cleaned solution and the verifier's hole report. It still has no access to the original thinking, so it works from the hole itself. Up to 3 revise cycles are allowed, and then the verifier vote is re-run on the revised proof. Some holes are fundamental, meaning the approach doesn't work. In that case the reviser is told to say so and return "Verdict: no confident solution" with whatever partial progress remains.